An engineer pastes several lengthy design specifications into one Claude API call, and the input passes 20k tokens. At that size the layout of the prompt deserves attention, and three changes help with current Claude models such as Claude 4.6 and later or Claude Haiku 4.5. Move the specifications to the top, enclose each one and its metadata in XML tags, and tell Claude to pull out the pertinent quotes before doing the work. Together these steps are the techniques of long context prompting, which applies to large documents and data-rich inputs of 20k+ tokens.